Chidi develops a mobile game backend and keeps a second terminal open, where he reruns his test script each time Claude Code writes a file. He wants that to happen by itself, without Claude pausing for the tests.

An async command hook on the `PostToolUse` event does this in Claude Code. A hook is a handler that runs automatically at a point in the session, the `matcher` picks the tool it follows, and `"async": true` sends it to the background:

```json
{
  "hooks": {
    "PostToolUse": [
      {
        "matcher": "Write",
        "hooks": [
          {
            "type": "command",
            "command": "/path/to/run-tests.sh",
            "async": true
          }
        ]
      }
    ]
  }
}
```

The script starts after every `Write` tool call, and Claude continues working immediately while `run-tests.sh` executes. The `async` field exists only on `type: "command"` hooks, and a background hook can't block Claude, even when the tests fail.